Every ticket a customer ever filed gets pasted into the prompt of a help desk summarizer for an internet provider. Nothing has hit a limit, yet the summaries now miss details that shorter prompts used to catch.

This symptom has a name on Claude Platform: context rot. The context window is all the text Claude can reference while generating a response, and a larger one lets the model handle more complex and lengthy prompts. More context isn't automatically better, though. As token count grows, accuracy and recall degrade. Curating what is in context is just as important as how much space is available, even with the 1M-token window that most Claude models have. For the summarizer, the fix is selection: send the tickets that bear on the current problem and leave the unrelated history out of the request.